`evaluated_permission: "deny"` on a Claude Managed Agents `agent.custom_tool_use` event requires nothing from the client. The custom tool is not run and no `user.custom_tool_result` is sent, because the server answers the call itself. A TypeScript loop over the beta `client.beta.sessions.events.stream` can therefore leave the case out of its switch:

```typescript
case "agent.custom_tool_use":
  switch (event.evaluated_permission) {
    case "allow": /* run, send result */ break;
    case "ask": /* confirm, run if approved */ break;
  }
  // On deny, do nothing: the server answers the call itself.
  break;
```